`/claude-api managed-agents-secure` runs a security guide check for Claude Managed Agents (beta). It examines an agent's settings against the guide titled "Secure your Managed Agents deployment". The check is read-only, so it does not modify the agent. This subcommand is available in the `claude-api` Agent Skill that is bundled with Claude Code.

```text
/claude-api managed-agents-secure
```